Admin teams that already run security, monitoring and data loss prevention (DLP) policies on their workplace applications can extend those same policies to Claude. What makes this possible is programmatic access to conversation content from Claude Enterprise, including chats, uploaded files and projects. Anthropic supplies that access to enterprise security and compliance teams through the Claude Compliance API.